Authors using a novel-editing tool talk with Claude across dozens of chapters, and the developer wants a button that condenses the conversation so far. The tool runs on Amazon Bedrock's `bedrock-runtime` endpoint.

Compaction on demand fits: it summarizes a conversation. On this endpoint it is in beta, works only on supported models, and is called through the InvokeModel API, not the Converse API. Resumable Messages is also in beta and also goes through InvokeModel. Anthropic's SDK calls InvokeModel, which reads betas from the `anthropic_beta` array in the request body.

```python
from anthropic import AnthropicBedrock

client = AnthropicBedrock(aws_region="us-west-2")

response = client.beta.messages.create(
    model="global.anthropic.claude-opus-4-6-v1",
    max_tokens=16000,
    betas=["compact-2026-09-04"],
    messages=[
        {"role": "user", "content": "Critique my opening chapter outline."},
        {"role": "assistant", "content": "The conflict arrives too late."},
        {"role": "user", "content": "Suggest an earlier turning point."},
    ],
    compaction={"type": "summarize"},
)
```

For models numbered 4.6 or lower, install the Python SDK with `pip install -U "anthropic[bedrock]<2"`. The latest SDK sends API version `2026-10-21`, which can return a 400 error on those models.